The fundraising coordinator at an animal shelter has a volunteer who can write scripts, and she wants every written remark that staff have saved in HubSpot exported with its text and its date and time. The volunteer asks which fields to request.

Those remarks are `notes` objects. According to the HubSpot CRM API reference in the hubspot plugin of anthropics/claude-tag-plugins, a note has two key properties: `hs_note_body` and `hs_timestamp`. Notes are ordinary CRM objects, so the volunteer lists them through the generic v3 endpoint and names both properties in the comma-separated `properties` parameter:

```
GET /crm/v3/objects/notes?properties=hs_note_body,hs_timestamp&limit=100
```

The `limit` parameter goes up to 100 for a list request. The same two properties matter when writing notes: `hs_timestamp` is required on create, in ISO-8601 or epoch milliseconds.